Most of Amara's work on a mobile game backend can happen anywhere, but now and then a task needs the tooling installed only on her own computer. She has been juggling separate cloud and local sessions and would like one place that handles both.

A Claude Code project combines the two ways of running. A cloud session executes on cloud infrastructure, while Remote Control executes on your own machine with your local MCP servers, tools, and project configuration available. In a project, the threads run in the cloud, and the project uses Remote Control to run a thread on your computer when you ask for one there.

Amara can leave routine threads in the cloud and ask for a thread on her computer when local tooling matters. That local thread relies on Remote Control, so her computer has to stay on.